**Organization sign-in from Claude Code and provider access**

Sign-in to an organization from Claude Code, administered through the Enterprise Admin Console, tells Claude Code where to send model requests: the provider or gateway on the **Connection** page. It doesn't grant the developer access to that provider. The access needed depends on the connection. For a gateway, or an Amazon Bedrock proxy that uses Identity provider sign-in (OIDC), each developer must be able to sign in to the gateway or proxy. For in-app Google, Workforce Identity, or Entra ID sign-in, the admin prepares that sign-in. For any other cloud provider connection, each developer needs cloud credentials.